**Q: I've run quality for years, and when a problem returns after a supposed fix I treat that as my strongest lead. Does Claude for Manufacturing's root-cause-capa skill see it the same way?**

It does. The skill calls `recurrence_prior_capa_failed` the highest-signal input available for its recurrence check. The value means that a previous investigation reached a conclusion, somebody implemented a fix, and the problem came back anyway. Two explanations follow: either the earlier root cause was wrong, or the corrective action never really happened. The skill says both possibilities are worth stating. It also says that the earlier 8D, the problem-solving report from the previous investigation, is worth reading before a new one is proposed.